Elena was going to run a new network service under her own admin login, which has `sudo`, because it was already there. The service is the self-hosted Agent Proxy (public beta), which carries traffic for her nonprofit's self-hosted Claude Code runners.

The proxy gets an account of its own instead: a non-root user named `agent-proxy`, with no `sudo` and no group that gives root. Its primary group is also called `agent-proxy` and contains that account alone, and its home folder has mode 700.

On her Ubuntu VM (Debian works the same way), Elena runs two commands from her own login. The first creates the account with its own group and no login shell, and the second closes its home folder to other accounts:

```bash
sudo useradd --system --user-group --create-home --home-dir /var/lib/agent-proxy --shell /usr/sbin/nologin agent-proxy
sudo chmod 700 /var/lib/agent-proxy
```